The **Require this organization in Claude Desktop** switch in the Enterprise Admin Console also narrows the account menu. While a user is in an organization that has it on, Claude Desktop's menu lists another organization only if that organization has turned on the same switch. A second condition applies when the app runs on the first organization's configuration with **Block other accounts after a member signs in** on: the other organization must also be an allowed one to be listed.